A Claude Tag session transcript is not a complete copy of what was posted in Slack. Claude does not receive every Slack post, so the transcript that the Compliance API remote session endpoints return to a Claude Enterprise organization can lack posts that exist in Slack. An organization that needs every post should hold on to its Slack history and not treat the transcript as a replacement for it.